**A new session stops the moment it is opened**

Priya, a backend developer, hands Claude Code a bug fix and immediately presses `Enter` on the new row to watch the work begin. On her older install, the session sometimes ended with `Session <id> was stopped while the respawn was in flight`, so she took to counting to ten before touching the row.

She was using agent view, the research-preview screen that `claude agents` opens for dispatching and monitoring background sessions. The error came from opening a session whose worker process was still starting. Claude Code v2.1.246 changed that case: when she opened a just-dispatched session during startup, Claude Code waited for the process and then attached her to the conversation. Releases before v2.1.246 could stop the session instead. On v2.1.246 or later, Priya can drop the counting and press `Enter` as soon as the row appears.